In threshold compaction, the compaction itself runs server-side, and its results travel back to the caller inside the API response. They are round-tripped statelessly through that response. Threshold compaction is a beta of the Claude Messages API that summarizes older context automatically when input tokens reach a trigger, 150,000 by default. This stateless round trip is the detail given alongside the feature's zero data retention eligibility, which has restrictions for Covered Models.